Three render tools, one each for a plan, a routine and workouts, appear in the tool list of a Claude plugin for gym training. Their exact names are `render_hevy_plan`, `render_hevy_routine` and `render_hevy_workouts`, with the last in the plural. They come with the plugin for Hevy, the mobile app that lets users log workouts, build routines and track progress over time.